**Skipping the hand-written loop**

Writing an agent by hand on the Claude API means managing the repetition yourself. Your code makes a request, looks for `tool_use` blocks (Claude's requests to call a tool), executes them, sends back `tool_result` blocks, and goes around again. Building it once shows where thinking appears and what has to be returned. A developer who prefers not to write this code can have the same loop run automatically by Claude Platform's tool runner.